**Invalid signature after streaming a Claude response with thinking**

*I assemble streamed Claude API messages by hand and save them to my database. The next turn fails like this. What am I losing?*

```text
messages.{i}.content.{j}: Invalid `signature` in `thinking` block
```

A `thinking` block, where Claude's reasoning is returned, has a `signature` that must go back intact. This 400 `invalid_request_error` tells you that it was truncated, altered, or sent empty.

Your setup has two places to check. In storage, make sure the full signature is saved, with nothing cut off. In streaming, the signature comes in a `signature_delta` event, which hand-written assembly can miss. Build the message with the SDK's helper, so that the event is kept.